# Design note: two Workspace settings that can't be undone

Update Workspace (`POST /v1/organizations/workspaces/{workspace_id}`) in the Claude API's beta organization API has two body parameters that are permanent once set. Automation that manages Workspaces should treat both as one-time decisions.

## `external_key_id`

This parameter attaches a customer-managed encryption key (CMEK) configuration, after which data stored for the Workspace is encrypted with the referenced key. The organization must have CMEK enabled, and the key configuration itself is created with the External Keys API. The field is write-once: an attached key can be neither detached nor replaced.

Rotation therefore doesn't involve this field. To rotate key material, rotate the underlying key on the cloud KMS, and the Workspace keeps the same `external_key_id`.

## `user_profile_id`

Attaching a user profile changes what the Workspace accepts. From then on, each inference request through the Workspace has to name that profile, and the API rejects requests that name no profile or another one. The attachment can't be swapped or removed. Resending the identical ID changes nothing, so a script that repeats the same update leaves the setting as it was. The attachment also holds the profile in place: it can't be deleted until every Workspace that has it is archived.

## Where the two settings meet

A user profile can't be set on a Workspace whose External Key isn't bound to that profile. Since the key can't be replaced afterward, check which user profile a key is bound to before attaching it to a Workspace that is meant to get a profile. The default Workspace is excluded altogether, as it can't have a user profile.